**`plugins.installation_settings`**

`client.beta.organization.plugins.installation_settings` has three beta methods in the Anthropic Python SDK. `update(target, *, plugin_id, **params)` sends POST to /v1/organizations/plugins/{plugin_id}/installation_settings/{target} and returns a `BetaPluginInstallationSetting`. `remove(target, *, plugin_id)` sends DELETE to that path and returns a `BetaDeletedPluginInstallationSetting`. In both, `plugin_id` is keyword-only. `list(plugin_id, **params)` sends GET to /v1/organizations/plugins/{plugin_id}/installation_settings and returns `SyncPageCursor[BetaPluginInstallationSetting]`.

```python
# client is an SDK client; the dicts hold request parameters
settings = client.beta.organization.plugins.installation_settings
settings.update(target, plugin_id=plugin_id, **update_params)
settings.list(plugin_id, **list_params)
settings.remove(target, plugin_id=plugin_id)
```